**Plugin rows in the Claude Code `/config` panel**

`/config` lists plugin settings in Claude Code v2.1.269 or later. Every option that an enabled plugin declares under `userConfig`, the `plugin.json` key for values users are prompted for, appears there as a row. Two kinds are left out: options marked `sensitive` and `multiple` lists. A plain endpoint string gets a row, while a masked API token doesn't.